Two setup guides are open in a developer's browser. He builds a plant-care chatbot for a garden center chain, wants his company's own encryption key on one Claude workspace, and can't tell which guide matches his account.

The Claude Console sidebar settles it. If it shows **Account managed by AWS**, he follows the procedure for customer-managed encryption keys (CMEK) on Claude Platform on AWS. There, he creates an AWS KMS key in his own AWS account, the one that hosts the organization, and attaches that key to a workspace.

If the sidebar doesn't show **Account managed by AWS**, that procedure is the wrong one, and he follows the separate "Set up CMEK with AWS KMS" procedure. Both guides involve AWS KMS, so the sidebar label is what he checks before creating anything.